`docker system df -v` is the starting point for full-disk recovery in self-hosted Claude Managed Agents on Docker Compose. From its output, choose the volume of a session that you no longer need, named `<project>-ws-<session-id>`. Next, find that session's container:

```bash
docker ps --filter label=cma-server.session=<session-id>
```

Stop the container with `docker stop`, which also removes it. Repeat the lookup and the stop for any session that is filling the disk.